**Q: I'm scoping a browser-based Zoom integration and want to know which features I can count on regardless of what device people use.**

A long list of them works everywhere. The browser support reference in the Zoom plugin, a partner-built Claude plugin, marks the following Zoom Meeting SDK for Web features as supported on Chrome, Firefox, Safari, Edge, iOS/iPadOS and Android.

For audio, that covers sending and receiving, along with PSTN call in and call out. For running a meeting, it covers breakout rooms, the waiting room, in-meeting chat including file sending, and cloud recording. Closed captioning, live transcription and live translation are available on all six platforms as well, and so are RTMP live streaming and webinar Q&A.